**Set a monthly spend limit** is the screen on the Linked billing approval page where a customer decides the app's spend cap, the most the app can bill them each month. The amount field is empty at first. The customer either types a figure in whole US dollars or clicks **Continue without a limit** and then confirms. Linked billing is in beta on the Claude API.